**How do I archive a service account? Claude API.**

Send a POST request to the account's path with `/archive` appended:

```
POST /v1/organizations/service_accounts/{service_account_id}/archive
```

This is the Archive Service Account operation, one of the beta organization endpoints in the Claude API, and `{service_account_id}` identifies the account being archived. The call must carry an OAuth access token that has the `org:admin` scope. You can get that token from `ant auth login --scope org:admin` or from a workload identity federation rule. Admin API keys are not accepted for archiving, so holding one does not let you make this request.